Round 5 of tuning a Claude-powered bird-call description tagger produced the highest train score yet, while the test score slipped below round 3's. The developer's script promoted round 5 to champion.

That promotion is wrong in the Claude API eval hill-climbing loop (`/claude-api hillclimb`). The loop splits cases into train, whose transcripts are read while iterating, and test, which measures the result. It keeps its progress in `_state.json`, and two fields there update under different rules. The round number is updated after every round. The `best` field changes only if this round's test score beats it.

For the tagger, `_state.json` therefore advances to round 5 while `best` stays with round 3. The train score still appears in the status table, but it plays no part in choosing the best variant.